A contract developer ships a brewery's label-copy generator with constants at the top of a file, such as a 128K reply ceiling and a 1M input window copied from a web page about Claude Opus 5. Whenever the brewery tries a different Claude model, someone has to look up the new numbers and edit the file.

The Models API replaces that chore. It lets code query a Claude model's limits and capabilities programmatically, including those of Claude Opus 5. The generator can look up the configured model, for example `claude-opus-5` on the Claude API, and use the answer in place of the hand-typed constants.

This matters here because Claude Opus 5 is a legacy model and Claude Opus 5.6 is the current Opus model. When the brewery migrates, the same lookup runs against the new model.